SEP-3415, the Model Context Protocol (MCP) Events extension created 2026-10-05, is additive. It defines new methods under `events/`, new notifications under `notifications/events/`, one new optional field on the `subscriptions/listen` filter, and five new error codes. No existing message changes. In particular, `notifications/resources/updated` and the `list_changed` notifications, which report that a resource or a list changed, keep their current definitions.